A workshop participant tries writing a three-line alert to a log file with a plain shell `echo`, and the file no longer holds one record per line. StockPilot's notify-templates skill, in Anthropic's cwc-workshops repository, warns about this and shows the method it wants.

Sending a notification means appending directly to `/mnt/user/sinks/outbox.jsonl` via Bash. The file is JSONL, one JSON object per line, and the skill's example uses the fields "channel", "sku" and "message":

```bash
python -c 'import json; print(json.dumps({"channel": "ops", "sku": "SKU-0012", "message": "..."}))' \
  >> /mnt/user/sinks/outbox.jsonl
```

Python's `json.dumps` is there so that newlines in the message are escaped; a raw `echo` would break the JSONL. This matters because the skill's templates for low-stock alerts, supplier emails and escalations all span several lines. The `>>` operator adds the new line to the end of the existing file.